A brand protection manager at a sportswear label spots a seller using a lookalike logo. She wants a demand letter prepared quickly but worries that an automated tool might send it before her boss has seen it.

The `/ip-legal:cease-desist` skill in the IP Counsel Plugin, part of Anthropic's claude-for-legal repository, will not send anything itself. It drafts the cease-and-desist letter (C&D), surfaces the relevant entry from the approval matrix, which is part of the practice profile gathered at setup, and then waits for the approver. The plugin's README states the reasoning in one line: "Sending a C&D starts a fight." So she can run the skill to get a draft, see which approval applies, and route the letter to that person. The draft, like every output of the plugin, is for attorney review.